**Q: I'm working through the AI Fluency for Educators course on Claude Academy. What does Lesson 4 actually cover?**

Lesson 4 is titled "Applying AI Fluency to learning materials and assignments." It teaches you to build the materials students work with, from lecture slides to assessments, together with an AI assistant. The method is the 4D framework, whose four parts are Delegation, Description, Discernment and Diligence.

By the end, you should be able to use the context you have already established with the AI for coherent material development, apply systematic quality control through Discernment, and build materials that work together as an integrated learning experience. The lesson includes a 10-minute video and a hands-on exercise.